# Managing background sessions in Claude Code

A background session is a Claude Code session that runs in parallel with other work and can be monitored from agent view, which `claude agents` opens. Each one has an ID such as `7c5dcf5d`, and four subcommands use that ID to inspect, halt, restart and remove the session.

Inspection comes first. `claude logs 7c5dcf5d` writes the session's recent output to the terminal. The argument can also be part of the session's name, but that form works only on Claude Code v2.1.290 or later; older versions need the ID.

Halting is the job of `claude stop <id>`. Claude Code accepts `claude kill` for the same action.

Restarting uses `claude respawn <id>`, which works on a session in either state, running or stopped. A session halted with `claude stop` can therefore be started again. The bulk form, `claude respawn --all`, restarts the running sessions, and one use for it is to move them onto an updated Claude Code binary.

Removal is narrower than its name suggests. `claude rm <id>` takes the session off the list, while the conversation transcript remains on the local machine, where `claude --resume` can still reach it. Claude Code may also refuse the deletion because of the session's worktree.

```bash
claude logs 7c5dcf5d      # read recent output
claude stop 7c5dcf5d      # halt the session
claude respawn 7c5dcf5d   # restart it
claude rm 7c5dcf5d        # drop it from the list; the transcript stays
```